Only one field is safe to read on an object whose kind your AI security server has never met, and that field is `type`. This holds for a label with an unrecognized `type` and for any future kind of actor. At present every actor is of kind `"user"`, but new kinds can arrive and have to be ignored, not rejected. The structure in question is the `actor` union, discriminated on `type`, in the frames sent by Inference hooks, a feature for Claude Enterprise organizations only.